**Drafting the kickoff email for an EFS applicant**

*Asked by a customer success lead:* I'm writing the email that gets a customer started on applying to Anthropic for Enterprise Frontier Safeguards (EFS). Should I generate every link now and paste it all in?

*Answer:* Start with "Apply from a vendor's link", the instructions you send the customer. The enrollment link comes when the customer is ready: you create it for the user profile for their internal use. Skip it if they tell you that they already linked that user profile.

One check comes before any of this if your platform has a non-promptable offering. In that case, check which customers you can serve with EFS before you send any links.